The Claude in Amazon Bedrock SDK packages also contain the client that calls Claude Managed Agents on Amazon Bedrock (beta). Install the latest SDK version with the same commands used for Claude in Amazon Bedrock. An SDK that is already installed should be upgraded through your package manager. Developers working without an SDK use the REST API reference that AWS's guide to Claude Managed Agents links to.